A real-estate listing writer configures its backup model by copying the whole request object into the backup's settings and swapping the model name. The Claude API returns a 400 `invalid_request_error` of this form:

```text
fallbacks.{index}: '{field}' is not a supported field. Supported: model, max_tokens, output_config, speed, thinking.
```

Server-side fallback, the beta (header `server-side-fallback-2026-07-01`) that retries a refused request on another model, lets each `fallbacks` entry set only five fields: `model`, `max_tokens`, `output_config`, `speed` and `thinking`. The copied object included a field that only the request itself can set.

The message identifies the entry by `{index}` and the offending name by `{field}`. Removing that field from the entry clears the error, and building entries from just the five supported fields avoids it.